Decagon, a customer support platform that builds AI agents with Claude, envisions uses beyond basic support. Anthropic's Decagon case study says the company pictures agents that proactively guide customers to success, educate prospects, handle sales qualification, and accelerate onboarding. CTO Ashwin Sreenivas said Decagon is in the business of understanding how organizations want to interface with their customers, and that once it has that understanding it can help scale it across every touchpoint.